**`files_from_dir` in the Anthropic Python SDK**

`files_from_dir` is a helper imported from `anthropic.lib`. It accepts the path of a skill directory, and its result is the value for the `files` parameter of `client.skills.versions.create`, the method that adds a version to an existing custom skill for Claude. The Claude Cookbook notebook on custom skills hands it the directory path of the skill, even when only one file in that directory was edited.

```python
from anthropic.lib import files_from_dir

skill_path = str(SKILLS_DIR / "analyzing-financial-statements")
version = client.skills.versions.create(skill_id=skill_id, files=files_from_dir(skill_path))
```

Here `SKILLS_DIR` is the notebook's local `custom_skills` folder.